The Preferred browser setting, found at Settings → Cowork → Preferred browser, lets a user switch at any time between the two browsers Claude can use in Claude Cowork. If the user already uses the Claude in Chrome extension, it keeps working and remains the default. If not, Claude uses the built-in browser in the Claude desktop app.